Tomás, a junior analyst at an asset manager, will present a recommendation to the investment committee next week. Last quarter a committee member asked where one figure came from, and he could not say. If he uses an AI tool for the research this time, he needs to be able to point to the origin of each claim.

Hebbia, a financial services AI platform powered by Claude, names this capability "Sources and audit." According to Hebbia's Claude Marketplace listing, "Every answer traces to its exact source," and the listing gives the purpose as work that holds up in front of clients and committees. For Tomás, this means an answer from Hebbia can be followed back to its exact source when a committee member challenges a number.